For two days, Amara's onboarding script has been polling a customer's Singapore bucket setup for Claude on Google Cloud's Agent Platform, waiting for approval that never arrives. The status has moved from `pending` to `failed`.

Waiting longer won't help. The script reads the user profile's Google-managed data controls from the Claude API with `GET /v1/user_profiles/{user_profile_id}/providers/google/data_controls`, a beta endpoint that needs `google-managed-data-controls-2026-09-01` in the `anthropic-beta` header. There, a customer-owned storage status of `type: "failed"` (`BetaGoogleManagedStorageRegionFailed`) means the region stopped retrying verification before the configured Cloud Storage bucket passed.

To find out why, Amara reads `failed_checks` on the `sg` entry of `storage.status` (`sg` is the `asia-southeast1` regional endpoint). It lists the checks that the last reported verification attempt failed. Verification restarts when the region is sent a bucket again, which can be the same bucket.